Developers sometimes rewrite the system prompt mid-session because they assume nothing appended later could be as strong. On Claude API models with preserved thinking, including Claude Mythos 5.1 and Sonnet 5.5+, that rewrite costs the reasoning produced before it. An equally strong option exists that leaves every earlier `thinking` block valid, because it adds to the end of the transcript and simply joins the record that subsequent blocks are verified against. It is the mid-conversation `role: "system"` message, which should be persisted with the transcript and replayed on later requests.